Pyvar Portfolio Analytics, a plugin in the Claude marketplace, covers three named approaches to portfolio optimisation among its 50 functions: Markowitz, Black-Litterman and risk-parity. Black-Litterman appears as "BL" in the plugin's short summary. The functions also include the Sharpe, Sortino and drawdown measures, written together as "Sharpe/Sortino/drawdown" in the description of the plugin's skill.